**Checking conversation length before the next agent turn**

An agent that watches how large its conversation has grown needs a token count covering everything: all messages so far, the `system` prompt and the `tools`. It gets that number by passing those pieces to Claude's token counting itself, with no `thread` field. This stays true when the loop's normal requests send only new messages against a server-held conversation, because message threads (Messages API beta, header `message-threads-2026-08-12`) don't support token counting. They don't support Message Batches either.